**Tradeoff levers on the Claude API**

A tradeoff lever is a cost control that lowers Claude API spend by giving up some model capability. Effort and budgets are the first levers of this kind, ahead of model choice and multi-model architectures. Free wins such as prompt caching, token hygiene and batch processing are different: they reduce the bill without lowering output quality, so they are applied earlier. Because overshooting on a tradeoff damages results, effort and budgets are swept against an eval (the project's scored set of tasks), with a single change per run that is then kept or reverted.